**Q: Does srt retry those `profile_stale_allow` entries itself? One on a huge folder never clears.**

It retries, within limits. In Anthropic Sandbox Runtime on Windows (alpha), `profile_stale_allow` marks a profile read entry that a grant refresh could not remove. Such entries stay recorded, and `initialize()` tries again on those paths alone, at most every six hours, on local volumes only, and never in a way that keeps another starting session out. The attempt is stopped after about ten seconds, so an entry on a tree too large to walk in that time is not cleared at session start and keeps its warning. To try all of them at any time, run:

```
srt-win profile retry-stale
```